**`thread=False` on the beta tool runner**

`thread=False` turns off message threads (beta) for the Python SDK's beta tool runner, which otherwise uses a thread by default. The choice is made when the runner is created:

- Python: `tool_runner(..., thread=False)`
- TypeScript: `toolRunner({ ..., thread: false })`
- C#: `ToolRunner(parameters, tools, thread: false)`
- Go: `BetaToolRunnerParams{DisableThread: true}`

A runner that creates its own thread defaults to `continue_unthreaded`, so it carries on without `thread` after a `thread_unsupported_request` error.